**Which tools does Claude get from the Blaze SQL plugin?**

Twelve, as shown in the plugin's Claude marketplace listing:

```
describe_tables
execute_sql
graph_sql_result
list_dashboards
list_saved_queries
list_schemas
list_tables
read_dashboard
read_saved_query
search_dashboards
search_saved_queries
suggest_schema_context_update
```

Going by their names, three tools deal with dashboards (`list_dashboards`, `read_dashboard`, `search_dashboards`) and three with saved queries (`list_saved_queries`, `read_saved_query`, `search_saved_queries`). Four names refer to tables or schemas: `describe_tables`, `list_tables`, `list_schemas` and `suggest_schema_context_update`. The remaining two, `execute_sql` and `graph_sql_result`, have SQL in their names. Blaze SQL, also written BlazeSQL, is the plugin that lets Claude query a database or data warehouse.